A graduate student setting up a research helper learns best by copying a working sample. She wants to see how model settings, tools and orchestration are written before changing anything.

The documentation for the Anthropic Terraform provider (public beta) gives an example of `anthropic_beta_agent`, the resource for a Claude Managed Agents agent. Here it is without its `description`, `metadata` and `system` lines:

```terraform
resource "anthropic_beta_agent" "example_beta_agent" {
  model = {
    id     = "claude-opus-5-5"
    effort = { high = {} }
    speed  = "standard"
  }
  name       = "My First Agent"
  multiagent = { multiagent_20261001 = { workflows = { enabled = {} } } }
  tools      = [{ agent_toolset_20260401 = {} }]
}
```

The example selects `claude-opus-5-5` with high effort and standard speed. Several choices are written as a named key holding an empty object: `high = {}` for effort, `agent_toolset_20260401 = {}` inside the `tools` list, and `enabled = {}` under `workflows` in `multiagent_20261001`. Note that `tools` is a list, while `model` and `multiagent` are single objects.